An operations analyst at an insurance software firm is asked to build a scorecard for the company's trial of agentic coding tools, which are tools that understand broader context and handle multi-step tasks. He needs to choose the columns.

Anthropic's article "How to scale agentic coding across your engineering organization" lists six indicators that teams track beyond lines of code:

1. Sprint throughput: changes in feature delivery speed.
2. Task completion time: how long standard tasks take before and after.
3. Migration velocity: time required to modernize legacy systems.
4. Developer satisfaction: surveyed time on repetitive versus creative work.
5. Onboarding duration: how quickly new hires become productive.
6. Cross-functional efficiency: how often other teams need dedicated engineering support.

The article's reason for using multiple indicators is that lines of code written captures activity but not necessarily value. The analyst can give each of the six its own column.